Getting an agent to keep revising until its work is good enough starts, in Claude Managed Agents, with a developer-written rubric describing a good output. Each result then goes to a grader that is separate from the agent and has a context window of its own, and the agent is returned to revision until the bar is met. This Claude Platform feature from Anthropic is called outcomes.